**Data extraction with structured outputs**

Structured outputs, which bind Claude's response to a JSON schema, fit extraction jobs. Take an email saying that John Smith (john@example.com) is interested in the Enterprise plan and wants a demo. The schema in `output_config.format` declares `name`, `email` and `plan_interest` as strings and `demo_requested` as a boolean, lists all four in `required`, and sets `additionalProperties` to `false`. With `claude-opus-5-6`, the response's text content block holds JSON like this:

```json
{
  "name": "John Smith",
  "email": "john@example.com",
  "plan_interest": "Enterprise",
  "demo_requested": true
}
```